A nightly job at a museum walks through the digital archive, which is served over Model Context Protocol (MCP), and sends each item to Claude for a caption. It runs smoothly for a while, then stops with an exception on an item stored in an unusual format.

The job uses the Anthropic TypeScript SDK's beta MCP helpers, which convert MCP types to Claude API types, and two of them are strict. `mcpResourceToContent()`, for placing a resource in a message, and `mcpMessages()`, for converting a prompt's messages, throw `UnsupportedMCPValueError` when the Claude API doesn't support a value. An unsupported MIME type triggers it, and so does a resource link.

`mcpResourceToFile()` differs: any MIME type is accepted. The odd item can be uploaded as a file:

```typescript
import { mcpResourceToFile } from "@anthropic-ai/sdk/helpers/beta/mcp";

const item = await mcpClient.readResource({ uri: "file:///archive/item-204" });
await anthropic.files.upload({ file: mcpResourceToFile(item) });
```

`mcpClient` is the connected MCP client.